**Design note: delivering Vertex keys to Claude Desktop on 3P**

Configuration keys reach Claude Desktop on 3P from an MDM profile, the local configuration file, the Enterprise Admin Console, or a bootstrap server that returns values to the app. For several Vertex keys, the bootstrap route carries extra conditions.

*User approval.* `inferenceVertexBaseUrl`, `inferenceVertexOAuthClientId`, `inferenceVertexWorkforceAudience`, `inferenceVertexWorkforceUserProject` and `inferenceVertexWorkforceOidc` are all consent required. A bootstrap-delivered value takes effect only once the user approves it. The exception is a server whose address was set by machine-scoped device management, and the `trustBootstrapDelivery` key overrides the default. The other three routes need no approval.

*Origin pinning.* `inferenceVertexBaseUrl` ("Vertex AI base URL", string, since 1.2581.0) holds a Private Service Connect endpoint for organizations that use one, and it has a second restriction. When a bootstrap server supplies the URL, it must share the origin of `bootstrapUrl`, or Claude Desktop drops it. Setting `bootstrapOidc` lifts the limit. An endpoint on a different origin can also go in an MDM profile, the local file or the Admin Console, where pinning does not apply.

*A key that may not need delivering.* `inferenceVertexWorkforceUserProject` (string, since 1.10628.0) names the GCP project for STS billing and quota. It defaults to the Vertex project ID in `inferenceVertexProjectId`, so a value is needed only when a different project should be used.

*A secret the Admin Console can set.* `inferenceVertexOAuthClientSecret` (string, since 1.2581.0) stores the secret of the Desktop-app OAuth client whose ID is in `inferenceVertexOAuthClientId`. The Admin Console can set it because Google does not treat secrets of that kind as confidential.